The payroll-prep skill in Anthropic's small-business plugin has Claude check that a payroll entry lands in the period matching the pay date, and this catches the month-end straddle, where a pay period ends in one month and is paid in the next. The skill's example is a period ending March 31 with an April 4 pay date. It posts to April cash and, if the owner accrues, to March wages. Claude is told to ask which treatment the owner uses and not to pick one.